**No `adaptive` thinking here. Per-model tools, one conversation, prefix failures. Options?**

Unify the configuration and clear the old thinking. On the Claude API, preserved thinking's prefix check confirms that the conversation before a replayed `thinking` block is unchanged, and a conversation whose models each have their own `system` or `tools` fails it where one model checks another's blocks. The usual handling is to send `prefix_mismatch_behavior` as `"drop_block"` on that model's requests, but that value needs `adaptive` thinking. Since you can't use it, move every model to one shared `system` and `tools`, and delete all earlier thinking a single time. Record that deletion so later turns don't resend the blocks.